**Trimming conversation history around background tool work**

An application that shortens long Claude conversations has to check tool calls that received results late. For a job still in progress, nothing may go: the `tool_use` block and every result so far remain. For a finished job, the `tool_use` block and the initial result stay whenever any subsequent result for it is still in the history. These are the retention rules for `messages` under async tools on the Claude Messages API.